An intern at a design studio is given a design id by a colleague and asked to push it to Facebook along with a video she made herself in QuickDesign. The QuickDesign CLI rejects the colleague's design with a 403.

The cause is ownership. Design ids passed to `quickdesign meta publish` must belong to the logged-in user, and any others are rejected with a 403. To see which designs she can publish, she lists her own library:

```bash
quickdesign design list --limit 20
```

Her colleague's design does not belong to her, so it cannot go out under her login.

The video raises a second question, because video designs need a thumbnail. She has nothing to prepare for that. The QuickDesign backend resolves the thumbnail automatically from the design row, so she passes the video's id with `--design` like any other design.